Moving "from data retrieval to strategic insight in seconds" is how an Anthropic executive described what institutional investors gain when Chronograph's portfolio monitoring platform is connected with Claude. He set this against traditional tools, which he said often create friction when investors try to get insights from the large volumes of portfolio data in private capital. The executive, quoted in Anthropic's case study on Chronograph, was Nicholas Lin, Anthropic's Head of Product for Financial Services.